# Worked example: scopes for a Zoom meeting poll tool

Suppose a developer is building a tool that prepares polls for Zoom meetings and reviews the outcome afterward. The granular OAuth scopes below come from `granular-scopes.md`, the reference in the OAuth skill of the partner-built Zoom plugin for Claude (anthropics/knowledge-work-plugins), which maps each Zoom API endpoint to its scope strings.

**Step 1: manage one poll at a time.** Creating a poll takes `meeting:write:poll`, fetching it takes `meeting:read:poll`, editing it takes `meeting:update:poll`, and removing it takes `meeting:delete:poll`. All four exist unsuffixed, with `:admin`, and with `:master`.

**Step 2: work with several polls.** Showing a meeting's polls calls "List meeting polls", scoped `meeting:read:list_polls`. Adding polls in bulk calls "Perform batch poll creation", scoped `meeting:write:batch_polls`. Both have `:admin` and `:master` variants as well.

**Step 3: read results.** "List past meeting's poll results" is listed with `meeting:read:list_poll_results` and its `:admin` form. A `:master` version is absent, which makes it the lone Polls endpoint without one.

**Step 4: add reports.** "Get meeting poll reports" sits in the Reports table under `report:read:list_meeting_polls`, in `:admin` or `:master` form. The other meeting reports come in the same two forms: `report:read:meeting` for details, `report:read:list_meeting_participants` for participants, `report:read:meeting_qna` for Q&A, `report:read:meeting_survey` for surveys and `report:read:meeting_activity_log` for meeting activities.

Written out in `:admin` form, the poll-related scopes for this tool are:

```
meeting:write:poll:admin
meeting:read:poll:admin
meeting:update:poll:admin
meeting:delete:poll:admin
meeting:read:list_polls:admin
meeting:write:batch_polls:admin
meeting:read:list_poll_results:admin
report:read:list_meeting_polls:admin
```